**Q: Receipts plugin report: does it break usage down by project?**

It does. The impact report generated by Receipts, a Claude Code plugin from the Claude plugin marketplace, covers three things. The first is what you shipped. The second is which projects that work went to. The third is each project's share of your Claude Code usage, which is the per-project breakdown you are asking about. If your Claude Code sessions were spread across several projects, the report shows how much of your usage each one accounted for alongside the work that came out of it. Receipts intends this content for justifying your usage to a manager or for writing a self-review.